**Claude Fable 5.1 stays quiet during long tool-calling turns**

*I've run agents on Claude for a while, and my system prompt has a line telling the model to keep its commentary down. On Claude Fable 5.1, users now watch long stretches of tool calls with almost no word on progress. How do I get updates?*

Two changes are needed, in order. Claude Fable 5.1 tends to write few progress updates during long tool-calling turns, so first delete any instruction that holds updates back, including that line about commentary. Then explicitly ask for the updates you want users to see.

A progress update here means user-facing text that the model writes as it works. More detail appears in the Claude Fable 5.1 prompting guide under "Ask for user-facing progress updates."